**What goes in the Zoom Apps SDK config call for an immersive layout app?**

The quick start in the Immersive Experiences guide of the Zoom plugin, a partner-built Claude plugin in Anthropic's knowledge-work-plugins repository, imports `zoomSdk` from `@zoom/appssdk` and calls `zoomSdk.config()` with `version: '0.16'` and eight capabilities. They are runRenderingContext, closeRenderingContext, drawParticipant, clearParticipant, drawImage, clearImage, getMeetingParticipants and onParticipantChange. This call comes first in the quick start, before the app starts immersive mode, the view in which a Layers API layout replaces Zoom's gallery view.

```javascript
import zoomSdk from '@zoom/appssdk';

await zoomSdk.config({
  capabilities: [
    'runRenderingContext', 'closeRenderingContext',
    'drawParticipant', 'clearParticipant',
    'drawImage', 'clearImage',
    'getMeetingParticipants', 'onParticipantChange'
  ],
  version: '0.16'
});
```